**How to investigate weak conversion numbers with Adspirer Marketing Analytics & Attribution**

Adspirer Marketing Analytics & Attribution, a read-only plugin in the Claude marketplace, offers several analyses that suit a campaign whose conversions look wrong. The steps below put them in one workable order.

1. **Check the measurement.** Ask for a conversion-tracking audit. It verifies that Google Analytics (GA4), Google Tag Manager, the Meta Pixel and Conversions API, and each ad platform's conversion actions are firing and configured correctly. The listing's reason for the audit is to catch problems before budget decisions rest on wrong numbers.
2. **Diagnose the funnel.** According to the listing, the diagnosis proceeds tracking → traffic → conversion → spend. When it reaches a broken step, it stops there instead of guessing, so a tracking fault ends the diagnosis before traffic, conversion or spend is considered.
3. **Look for waste.** The wasted-spend analysis surfaces keywords, ad sets, ASINs (Amazon's product identifiers) and placements that spend money without converting.
4. **Look for anomalies.** The same analysis flags sudden shifts in cost per click or conversion rate and compares performance with prior periods. Both the waste and anomaly checks are read-only.

Two of the plugin's tools carry names that match the first two steps: `audit_conversion_tracking` and `diagnose_funnel`. They belong to a group of eight tools that sit beside the per-platform ones. The other six are `competitor_ads_research`, `get_campaign_performance`, `get_meta_campaign_performance`, `get_connections_status`, `get_usage_status` and `get_tool_schema`.